Spelling out a sampling parameter at its default value looks harmless, but some Claude models fail the request anyway. For them the value is irrelevant: any request containing `temperature`, `top_p` or `top_k` comes back from the Claude API as a 400. The models that behave this way are Claude Opus 4.7 and later. Claude Opus 4.6 differs, since it accepts the three parameters under API version `2023-06-01`, so code moving from Opus 4.6 to Opus 4.7 has to drop them.